Google Cloud is settled as the home for a community theater's costume-inventory agent, and the volunteer developer hopes to build it on Managed Agents. The agent should look at what a stock search returns before reserving anything.

That look between tool calls is interleaved thinking. Where it is offered depends on which of two Google Cloud options the theater uses. Claude Models on Google Cloud (Google managed) lists the feature for the Messages API only. Claude Models on Google Cloud (Anthropic managed) lists it for both the Messages API and Managed Agents.

To keep the Managed Agents plan, the developer picks the Anthropic-managed option. There the feature is always on as part of adaptive thinking, which Managed Agents sets, with models such as Claude Sonnet 5.6 Available. On the Google-managed option, the listed route is the Messages API, where it is on by default.